**Step 12 of `custom-connector`: say how it will break**

The last workflow step of the `custom-connector` skill, in Anthropic's Claude for Manufacturing plugin, has Claude explain a connector's failure modes while the customer is still paying attention. The list covers token expiry and the renewal path, vendor API changes that arrive without warning, rate limits, schema drift at Tier 4 (a read-only database view), and task limits at Tier 5 (a Zapier bridge). The step rests on the principle that "A connector that fails silently is worse than no connector."